**Q: Reviewing a teammate's Claude Managed Agents config. He never mentions web access anywhere, so the agent has no web tools, right?**

Not if his tools entry is the bare `{type: agent_toolset_20260401}`. That entry names the prebuilt toolset, and with nothing else specified it turns on all eight of its tools: `bash`, `read`, `write`, `edit`, `glob`, `grep`, `web_fetch` and `web_search`. Silence about the web tools therefore leaves both of them enabled. Ask him to name the two web tools and switch them off in `configs`, which is the recommended starting point:

```yaml
type: agent_toolset_20260401
configs: [{name: web_fetch, enabled: false}, {name: web_search, enabled: false}]
```

Both tools should always be listed explicitly instead of depending on the API default. The six file and shell tools stay available, and a web tool can be flipped to `enabled: true` later if the job calls for it.